Speko, a plugin in the Claude marketplace, lets Claude transcribe a recording from a link. Once Speko is connected, the user pastes the link and asks for the transcript, for example by saying "Transcribe this Dropbox recording with word timestamps". The listing offers a similar first prompt for Drive: "Transcribe this Drive recording and give me word timestamps."